**Q: I've inherited a script from late 2023 that hardcodes the API address as a string. Was that the only way to point the Anthropic Python client somewhere back then?**

It depends on the version the script was written against, since two more options appeared that autumn. The address you mean is the base URL, set through `base_url` on the client of the Anthropic Python SDK (anthropic-sdk-python). Version 0.5.0, released on 2023-10-18, added support for passing `httpx.URL` instances to `base_url`, where `httpx.URL` is the URL type of the httpx HTTP library. Version 0.7.0, released on 2023-11-15, added support for reading the base URL from an environment variable. A script built on 0.4.0 or earlier predated both additions.